The absence of a date does not reveal whether a Claude API model string is a pointer or a fixed snapshot; the model's generation does. For a Claude 4.5 model, the dateless form follows the most recent dated snapshot of that minor version, which makes it an alias. `claude-haiku-4-5` is one. For the Claude 4.6 generation and later, the dateless form is the snapshot itself and not an alias, as with `claude-sonnet-4-6`.